**Q: I'm new to Claude Managed Agents and just cloned claude-quickstarts to try the Sentry example. Where is the agent actually described, and how do I get it created?**

In the claude-quickstarts version of the Sentry × Claude Managed Agents example, the definitions are YAML files. The vault, the environment and the agent are all defined in `agents/sentry-triage/*.yaml`. They are then created with a setup script and the `ant` CLI, a command-line tool:

```
./agents/setup.sh
```

For background, Claude Managed Agents is Anthropic's hosted runtime for stateful, tool-using agents: you define an agent and a sandboxed environment once, then run them in sessions. The Sentry example keeps those definitions in YAML, with the agent's `model` set in `agents/sentry-triage/agent.yaml`.